**Q: We manage our staff's iPhones and iPads through Microsoft Intune. Is there a managed version of the Claude app we can hand out, and since when?**

There is. On October 5, 2026, Anthropic announced in the Claude changelog that Claude for Intune was available. With it, organizations that use Microsoft Intune to manage iPhones and iPads can give their employees a managed Claude app. Anthropic said this covers both company devices and employees' personal devices, so a mixed fleet can use the same app. The changelog entry filed the release under the Mobile surface, for IT and admins, and for Enterprise accounts. Your plan needs to be Enterprise with SSO (single sign-on) set up for Claude.